Someone watching a Claude Code conversation with the experimental Code Mode on sees tool calls, for instance the diff from an edit, but not the JavaScript that Claude wrote to make those calls. To inspect the script, the user presses `Ctrl+O`, which brings up the transcript viewer. There, every piece of code has its own **Code** row, collapsed at first and accompanied by a hint that explains how to expand it.